**Retention period for Claude Tag sessions** is a setting for Claude Tag, the product in which Claude works in Slack. It is found under **Organization settings > Data and privacy** at `claude.ai/admin-settings/data-privacy-controls`, not on the main Claude Tag admin page. On the Enterprise plan, two kinds of people can change it: an Owner, or a member whose custom role sets **Privacy** to **Can manage**.